The finance person at a small validator business sees one combined line for staking income in TRES Finance. He wants to see each payout behind it, and also how much is currently tied up or waiting to be collected.

The tres-report-advisor skill in the TRES Finance plugin for Claude Code splits staking rewards into two questions. For individual reward transactions behind a rollup, an entry that aggregates several transactions, it recommends Rollup Breakdown (`ROLLUP_BREAKDOWN`). For current staking position balances, it recommends Asset Balances (`RAW_BALANCES`), filtered to Balance State = "Locked" or "Claimable".

The skill adds that Rollup Breakdown only matters when the organization uses rollup rules; without aggregation it is empty or identical to the Transaction Ledger.